**Predict the outcome: three runs of the MCP tunnel setup component**

This exercise uses Anthropic's Helm chart for MCP tunnels on Claude Platform, which are in research preview and require an access request. The cluster uses programmatic access, where a setup component authenticates through a Workload Identity Federation rule and provisions the credentials. In `values.yaml`, `tunnel.id` is `""` and `api.wif.workspaceId` is not set.

**Run 1.** An operator enters:

```bash
helm install mcp-tunnel \
  oci://us-docker.pkg.dev/anthropic-public-registry/charts/mcp-tunnel \
  --version 2.1.0 \
  --namespace mcp-tunnel --create-namespace \
  -f values.yaml
```

*Does the prompt return at once?* No. The setup component is a pre-install hook Job, and Helm waits for it. After a successful run the Job is gone, because Helm deletes it.

*Is a tunnel created, and where?* Yes, since the ID was empty. It goes into the workspace that the federation rule targets, which here is the organization's default workspace. Setting `api.wif.workspaceId` would have changed that. The new ID and domain are written to the `mcp-tunnel` Secret.

*How does the operator get the domain for verification?* By decoding the `tunnel-domain` key:

```bash
kubectl -n mcp-tunnel get secret mcp-tunnel \
  -o jsonpath='{.data.tunnel-domain}' | base64 -d
```

**Run 2.** The release is upgraded and `tunnel.id` is still empty. *How many tunnels exist now?* One. The setup component reads the ID saved in the Secret and uses it again.

**Run 3.** The operator rotates the tunnel token, which runs setup once more. *Any change in the count?* None, for the same reason.

**Variation.** Had `tunnel.id` held a `tnl_...` value from the Claude Console in run 1, the chart would have attached to that tunnel and created none.